"Can I just send it again right now?" The developer of a board-game café reservation system has learned that her connector review request was canceled because a change she made to her OAuth app started a review of that app. Her connector has dropped back to one of two statuses, **Test link only** or **Not approved**.

She had made the request for sign-up from your connector, which lets a dialog box in Claude offer **Continue with Claude** to people who add a connector. It remains off until Anthropic turns it on for the listing. Recovery has a fixed order: wait for the app's review to end, then request the connector review again. In the Claude Console, she finds the connector under **Connectors** on the app's **Settings** tab.

Signing in with Claude is a Beta Service. It can change and might not be suitable for production use.